**Our Inference hooks server has been live for a week, and hosted Code Review runs on our GitHub pull requests never show up at the endpoint. I thought every model call in our Claude Enterprise org got a verdict?**

Not every call does. Inference hooks allow or deny each *governed* request and each *covered* file in real time, and anything outside those two groups gets no verdict.

Governed requests are the inference requests behind a user's conversation or session. Code Review (research preview) makes model calls of its own, which aren't governed and aren't sent to your endpoint. A review that a user runs locally in Claude Code with `/code-review` is governed.

Files have a similar boundary. File checks are in beta, need **Check files** on, and cover only some uploads on claude.ai.